**Why would sandboxes fail their startup checks after I enable the egress gateway for self-hosted Claude Managed Agents on Kubernetes?**

Look at node-level DNS first. With the egress gateway (the `cma-egress` proxy) in use, a sandbox that can reach node-level DNS fails its startup checks. Turn that DNS off on the sandbox nodes, and do it before you enable the gateway.

Two other cluster preparations belong to the same stage. If any network policy of your own allows cluster DNS, exclude the sandboxes from that policy. If the cluster runs on Azure Kubernetes Service (AKS), it has to meet the AKS requirements for `gateway` mode, which is the value that `egress.mode` takes in `cma-values.yaml` when sandboxes use the gateway.